`setup.sh` in Anthropic's road trip planner quickstart runs `ant apply` on four files: the planner agent, the reviewer agent, the environment and the vault. In the two agent Markdown files, the frontmatter is the configuration and the prose is the system prompt. The planner's roster names the reviewer's file, so `ant apply` creates the reviewer first and pins the planner to its version.

```
agents/roadtrip-planner.md
agents/plan-reviewer.md
environments/roadtrip-planner.yaml
vaults/roadtrip-planner.yaml
```